Amara's marketing agency uses several custom subagents, and she wants the list of running jobs to say which helper is doing each one. Until now she has guessed from keywords in the job's text.

In the TypeScript Agent SDK, the `background_tasks_changed` message (`SDKBackgroundTasksChangedMessage`, Claude Code v2.1.203 or later) lists the live background tasks in its `tasks` array. Every entry has `task_id`, `task_type` and `description`, and may have `run_id`, `subagent_type`, `parent_task_id` and `ambient`. On entries whose `task_type` is `"local_agent"`, meaning a subagent, `subagent_type` names the type, such as `general-purpose` or a custom subagent's name. That field requires Agent SDK v0.3.293 or later. `run_id` and `parent_task_id` need v0.3.292, and `ambient` needs v0.3.247.

```typescript
if (message.type === "system" && message.subtype === "background_tasks_changed") {
  for (const task of message.tasks) {
    console.log(task.subagent_type ?? task.task_type, task.description);
  }
}
```